**Starting a thread from a `compaction` block**

A `compaction` block holds the summary that the API writes under compaction at a token threshold, which beta message threads support on the Claude API, Claude Platform on AWS and Claude in Microsoft Foundry. To send only that summary with the SDK thread helper, first confirm that the block's `content` is not `null`. Then start a new thread from the helper's params, setting `messages` to one `assistant` message that contains nothing but the block. If the response has `stop_reason: "refusal"`, the helper has taken back the messages given to that call, so put them in your next request.